The decoded payload of a Google identity token requested for Claude API Workload Identity Federation looks like this sample:

```json
{
  "iss": "https://accounts.google.com",
  "aud": "https://api.anthropic.com",
  "sub": "104892...",
  "azp": "104892...",
  "email": "inference-worker@my-project.iam.gserviceaccount.com",
  "email_verified": true,
  "exp": 1775527120
}
```

Google is the issuer in `iss`, and `aud` shows the Anthropic audience. The shortened number in `sub` stands for the service account's opaque unique ID, while `email` gives the account's readable address. An Anthropic federation rule should match on both `sub` and `email`.